Engineers at a small studio keep pasting error reports into Slack so Claude can read them. Their admin, Lena, would rather let Claude look in the tool directly, so she adds a Claude Tag connector, which gives Claude its own credential for a service. She needs the **Owner** role or the **Claude Tag Admin** permission.

1. Go to **Organization settings > Claude Tag** (`claude.ai/admin-settings/claude-tag`). Under **Claude's access**, select the **Claude's connectors** tab and click **Add**.
2. In the **Add a connector** dialog, search for the service and select it. **Connected** marks a service Claude already holds a credential for. For an unlisted service, select **Custom connector** at the bottom.
3. Enter the credential from the service's dedicated account, check the hosts under **Allowed websites** on the **Advanced** tab, and click **Connect**.

A service's first credential added here is on in every workspace and channel once saved.